The `--lock-file <path>` option names the lockfile explicitly. Without it, `ant apply`, the `ant` CLI command that manages Claude API resources as files, searches upward from the current directory to find one. The option is useful when a project targets several organizations or workspaces, each of which needs a lockfile of its own. A lockfile whose organization or workspace differs from that of your credentials is refused.

```bash
ant apply --lock-file <path>
```